**Q: I've built plenty of workflows step by step. When did Tines add agents, and how do they differ from laying out all the logic myself?**

Tines, the workflow automation platform for security and IT teams, launched Agents in late June 2025 as a tier 1 product; Anthropic's case study called it Tines' latest one at that tier. Agents uses Claude Sonnet to enable fully or partially agentic workflows with reasoning and tool use. The difference lies in when the logic gets handled: according to the case study, these agents can handle workflow logic dynamically during execution, reducing complex multi-step processes to single operations. A workflow can be entirely agentic or only partly so.